After two years of recording lessons in Tella, a language tutor has a large pile of videos. He already uses Claude for lesson planning and wonders whether he could handle the videos in the same conversation, simply by saying what he wants.

The Tella connector in the Claude marketplace does this. It brings his entire Tella library into Claude, not just a single file, so he can edit and manage videos in plain language. The listing sums it up as "Edit, polish, and publish your Tella videos by chatting with Claude." To start, he opens the Tella listing and chooses "Add to Claude." From then on, a request to change, tidy, organize or publish one of his Tella videos is an ordinary chat message to Claude.